**Text and tool calls stay, reasoning goes**

After writing its own summary, an assistant built on Claude Sonnet 5.5 resends the four latest turns unchanged so that exact wording survives. Those turns should keep their text and tool calls but lose every `thinking` and `redacted_thinking` block. If the app repeats this each time history grows, it gives up reasoning each time, and that loss is worth measuring against the Claude API's `drop_block` setting (degrade and keep serving). The repeated form is rolling keep-last-N compaction under preserved thinking.